**A flag on someone who was set up months ago**

Samir, an Owner at a manufacturing company on Claude Enterprise, gave a plant manager the ability to run Claude usage reports in the spring. After a cleanup of member settings, he reviews the list of people he added and notices a badge on her row.

The list is **People with access**, reached through **Manage access** on the **Analytics > Smart reports** page, and the badge reads **Not on Custom roles**. On the row of a person already added as a smart reports delegate, it means that their access level changed after they were added. Delegates must be on the **Custom roles** access level, which is set per member.

Samir fixes it by opening **Organization settings > Members** and changing the plant manager's access level back to **Custom roles**.